# Support reply: "Will our fallback credit code work on Amazon Bedrock?"

Thanks for the details. You retry Claude refusals on a second model through the Claude API in Python, and you want to know what changes on Amazon Bedrock.

**Availability.** Fallback credit, which bills a retry at model-specific cache read prices when it sends the refusal's token, is in beta on Amazon Bedrock, including bedrock-runtime. It has the same beta status on the Claude API, Microsoft Foundry, Claude Platform on AWS, and both variants of Claude Models on Google Cloud (Anthropic managed and Google managed).

**Token binding.** Amazon Bedrock has no workspaces, so the token is bound to your caller identity. The Google managed variant of Claude Models on Google Cloud works the same way.

**Models.** The beta lists these models:

- Sonnet: claude-sonnet-5-6, claude-sonnet-5-5
- Opus: claude-opus-5-6, claude-opus-5-5, claude-opus-5
- Mythos: claude-mythos-5-2, claude-mythos-5-1
- Fable: claude-fable-5-2, claude-fable-5-1, claude-fable-5

**One line to fix.** Your handler continues the partial response only under `if details.fallback_has_prefill_claim:`, where `details` is the refusal's `stop_details`. Some cloud platforms can leave that flag out, and your test would then skip a continuation that should be tried. Only an explicit `false` should rule it out:

```python
if details.fallback_has_prefill_claim is not False:
```

**Request shape.** You set the beta header only on retries. Anthropic's Python recovery example puts both the header and the cache setting on the first request too, by sending every call through one function:

```python
client.beta.messages.create(
    model=model,
    max_tokens=1024,
    cache_control={"type": "ephemeral"},
    messages=messages,
    fallback_credit_token=token or anthropic.omit,
    betas=["fallback-credit-2026-07-01"],
)
```

With `token` set to `None`, `anthropic.omit` takes its place, which lets the same call serve requests that have no token.